To stop a wedding-planning chatbot's history from growing without end, its developer wrote Rust code that deletes every message older than two weeks. Now they want Claude Platform to manage the conversation's context, but they can't find a simple on/off setter for it.

The feature is compaction, which is in beta. The Claude API Rust SDK (also in beta) configures it as a context management edit: a `BetaCompact20260112Edit` added to a `BetaContextManagementConfig`.

```rust
use anthropic::types::beta::messages::{
    BetaCompact20260112Edit, BetaContextManagementConfig, BetaMessageParam, MessageCreateParams,
};

let mut params = MessageCreateParams::new("claude-opus-5-6", [BetaMessageParam::user("Plan our venue visits")], 16000)
    .add_beta("compact-2026-01-12")
    .context_management(BetaContextManagementConfig::new().add_edit(BetaCompact20260112Edit::new()));
```

All four types come from `anthropic::types::beta::messages`. `MessageCreateParams` has no `Beta` prefix, yet it must be imported from that module rather than from `types::messages`. The `add_beta()` call is also required, since the field alone doesn't add the header.